**`url_sources.server_tool_results` (Managed Agents `web_fetch`)**

`server_tool_results` sits inside `url_sources` on the `web_fetch` tool config of a Managed Agents agent, as returned by Create Agent on the Claude API (`POST /v1/agents`, beta header `managed-agents-2026-04-01`). It covers two tools, `web_search` and `web_fetch`, and controls which of their results contribute URLs that may be fetched. Its type is `BetaManagedAgentsWebFetchURLSourceToolFilter` or null. If it was never set, the response gives null, and the results of both tools are allowed as URL sources.